A support engineer copies her old settings file into the newer copy of Anthropic's trip-planning demo, and the app doesn't pick up any of her values.

The road trip planner, a Claude Managed Agents example, changed its configuration when it moved from anthropics/claude-cookbooks to anthropics/claude-quickstarts. Two differences explain her problem. First, the new version reads its configuration from `.env`, not `.env.local`. Second, the resource IDs are named with the pattern `CLAUDE_*`, not `ROADTRIP_PLANNER_*`. Two examples of the new names are:

```
CLAUDE_VAULT_ID
CLAUDE_AGENT_ID
```

Her file has the old filename and the old prefix, so neither matches what the claude-quickstarts version expects. She needs her configuration in `.env`, with the resource IDs under their `CLAUDE_*` names.